Before launch day, a developer at a museum network drafts a preflight checklist for a collections-research assistant. The team expects every request to leave a readable copy in its own bucket, and the checklist so far covers only the bucket and the workspace.

It needs one more line. With Enterprise Frontier Safeguards (EFS, in beta) on Claude Models on Google Cloud (Anthropic managed), the Compliance API should be on before the first request is sent, and it should remain on. A request made while it's off might have no Transcript, and turning the Compliance API on afterward might not fill that gap.

To verify, open the Claude Console's Compliance page at `https://platform.claude.com/data-controls/compliance` and find the **Compliance API** toggle. During workspace setup, do this in another browser tab and stay on the Data retention page, where the choices aren't saved yet.